`helm template` renders the Kubernetes manifests of the MCP Tunnels Helm chart so they can be inspected before installation. MCP Tunnels is the private beta feature that connects Claude to private MCP servers. The chart requires `api.token` to render, but `helm template` does not call the API, so a placeholder value works:

```shell
helm template mcp-tunnel \
oci://us-docker.pkg.dev/anthropic-public-registry/charts/mcp-tunnel \
--version 0.1.0 \
-n mcp-tunnel \
-f values.yaml \
--set api.token=placeholder > rendered.yaml
```

The resulting `rendered.yaml` is then reviewed according to the organization's practices for vetting third-party manifests.